**Q: Boss wants proof that tool search shrank our Claude API input. Can I get the number without paying for a model call?**

Not from the token-counting endpoint, which rejects server tools and therefore can't size a request that uses tool search. The workaround is a real request with output capped at a single token:

```
max_tokens: 1
```

Send your normal request with that setting and read the billed input from the response's usage meters: `input_tokens`, `cache_creation_input_tokens` and `cache_read_input_tokens`. Do it once for the configuration with all definitions loaded and once with `defer_loading` on the rarely-used tools, then compare. This is a paid model call, though a tiny one, so get the spend approved as you would for any other test that bills tokens.